Mireille, a soil ecologist, has three seasons of sensor readings and wants them cleaned, merged and modeled. She sends the request in a chat with Claude Science, the set of plugins and interactive viewers that lets Claude write and run code on research data. Instead of a finished figure, she gets a proposal describing the work Claude intends to do.

Nothing has gone wrong. In Claude Science, Claude may present a plan in two situations: ahead of long work, and when a decision belongs to the user. Mireille's job is lengthy, so the first case applies. Claude does not show a plan for every such request, so she should not count on always seeing one. When a plan does appear, she can approve it, tell Claude what to change, or edit it herself.